**Why a subagent may have fewer built-in tools**

A Claude Code subagent with fewer built-in tools than you expected may simply be running concurrently with your conversation instead of blocking it. Claude Code gives that kind of subagent a reduced selection compared with the foreground kind, unless it is a conversation fork or a resumed foreground subagent. The narrower tool set is a property of background subagents.